**Must an agent call `wait_for_message` to receive anything? Claude Cookbook async multi-agent orchestration recipe, Python.**

No. Messages also arrive automatically, appended to the result of any other tool call, so a busy agent receives them without waiting. The `wait_for_message` tool takes no inputs and blocks until another agent sends something, which makes it suitable only when the agent has nothing else to do. The tool's description passes that guidance to the model:

```python
WAIT_FOR_MESSAGE = {
    "name": "wait_for_message",
    "description": (
        "Block until another agent messages you. Note: messages also arrive automatically appended "
        "to the result of ANY other tool call, so only use this when you have nothing else to do."
    ),
    "input_schema": {"type": "object", "properties": {}},
}
```